**Troubleshooting plugins from the Manage plugins view in VS Code**

*Honestly, the last time I tried adding a plugin marketplace in the Claude Code extension it failed and I was lost. Has that screen become any more helpful?*

It has. Claude Code 2.1.336 (December 3, 2026) improved Manage plugins in the VS Code extension in several ways. When adding a marketplace fails, the view shows the source that was being added. When something fails to load, the error says where to look.

The remaining changes were limited to the extension's new look. There, installed plugins got a switch and a single menu, and they say when a server fails. If you retry that marketplace on 2.1.336 or later and it fails again, start by checking the source shown.